At a logistics firm, a backend engineer wants a nightly job to pull Zoom meeting details for every employee. Nobody will be at a keyboard to sign in or click an approval button when it runs.

Server-to-Server (S2S) OAuth is the Zoom authorization type meant for this. According to the scopes reference in the Zoom plugin, a partner-built Claude plugin in anthropics/knowledge-work-plugins, S2S OAuth is intended for backend integrations. It doesn't require user login, and it gives access to all users in the account with no user consent.

S2S uses admin-level scopes, meaning permissions whose names end in the `:admin` suffix. For her read-only job, the matching scope is `meeting:read:admin`, which views meeting details. The unsuffixed `meeting:read` belongs to User OAuth and covers only the current user's data.